# Design note: what changes when `issuer_url` changes

**Context.** Our organization trusts an external OIDC identity provider for the RFC 7523 jwt-bearer grant. The Claude API stores that trust as a federation issuer, a `BetaFederationIssuer` object. The provider is moving to a new URL, and we plan to follow it using the beta Update Federation Issuer endpoint, `POST /v1/organizations/federation_issuers/{federation_issuer_id}`.

**Effect on matching.** The `issuer_url` body parameter, a string of at least one character, replaces the value compared with the JWT's `iss` claim. That comparison is exact, so the new value should be copied from the `iss` claim in the provider's new tokens.

**Effect on keys.** The field can have a second job. If the issuer uses discovery mode and has no `discovery_base`, Anthropic fetches the OIDC discovery document and the signing keys from `issuer_url`. For such an issuer, one edit changes both the expected `iss` and the JWKS source, the place the keys are read from.

**Changing the key configuration directly.** The `jwks` parameter takes one of three shapes: `BetaJWKSDiscovery`, `BetaJWKSExplicitURL` or `BetaJWKSInline`. Although the endpoint updates partially, setting `jwks` overwrites the full JWKS configuration in one step, so the request has to contain the complete shape we want.

**Constraint.** If the new URL belongs to a well-known shared platform, the update is rejected while any live rule under this issuer would not constrain tenant identity. A single such rule blocks the change.

**Plan.** We review the issuer's live rules for tenant constraints, check whether it is a discovery-mode issuer without `discovery_base`, and then send the new `issuer_url`.